**Progressive disclosure on the Claude API**

Progressive disclosure is a way to lower input-token spend on the Claude API: each request carries what the task needs, and the model fetches the rest when it needs it. Three common applications differ in what gets deferred.

*Documents.* A large reference manual that is pasted into every prompt can sit behind a tool or skill, from which the model retrieves individual sections. The move is a poor trade in two cases. If most calls consult most of the manual, little is saved, since a document in the cached prefix (the opening part of the request that prompt caching reuses) is already cheap. If an eval shows misses on cases that hinge on rules the model must now go looking for, the saving has cost accuracy.

*Tool definitions.* Tool search, with `defer_loading` set on rarely-used tools, loads those definitions only on demand. The search step is overhead until schemas exceed roughly 10K tokens, a size that MCP servers reach quickly.

*Data.* Big tables and artifacts can be mounted through the Files API and processed with code execution, so the computation happens in a sandbox and only the answer enters context. With nothing to extract or compute, the round-trip just adds tokens.

The prompt text deserves the same scrutiny. Instructions written for an older Claude model make a newer one over-work, so dated wording is worth auditing unless the prompt surface is small and was audited recently.

All of these changes share one limit. Cost is measured per completed task, and shrinking the prefix does not guarantee a cheaper task: the model may spend extra discovery turns fetching material that it used to read inline. Each change is therefore run against the project's eval and kept only if cost and quality support it.